**So I typed this into Claude: "I was reading about renewable energy and geothermal energy sounds neat. What countries use it?" Seems fine to me, but a coworker said I could word it better. How?**

Turn the question into an instruction for Claude:

```
Identify three countries that use geothermal energy. Include generation stats for each.
```

This rewrite applies the principle of being direct, which means giving Claude instructions instead of questions and opening with an action verb. Your version begins with background about what you were reading and ends with an open question. The new version starts with "Identify," fixes the number of countries at three, and asks for generation stats for each one.